An unread result can restart a session by itself. Say a workflow run in Claude Managed Agents (beta), one execution of a program the agent wrote to run many agents, has ended, and the agent's turn failed on an error before it read the result. The server starts another turn with no client input, so the status goes back to `running` and your client should wait for the following idle. Loops that stop at the failure don't wait for this, so consider it when you handle the stop reason `retries_exhausted`.